Where does the baseline go when an adapter lists the variants of a hillclimb eval on Claude Platform? It goes in the first position. Sequence is meaningful in `state.json`, the adapter-to-renderer file, because its arrays preserve order. An adapter that emitted `"v1"` ahead of `"baseline"` would break this rule of the v2 schema. The list in question is required, has type `Variant[]`, and is stored under the key `variants`.